A real-estate site generates property listings with Claude Sonnet 4.5. The developer set a randomness value on each request, and he writes the first few words of the model's reply himself so that every listing opens the same way. On Claude Sonnet 5.6 the requests return errors.

Both habits are the cause. The randomness value is `temperature`, a sampling parameter. Sampling parameters must be removed from Messages API requests when moving to Claude Sonnet 5.6 from Claude Sonnet 4.6, Claude Sonnet 4.5, Claude Sonnet 4, or Claude Haiku 4.5.

Writing the start of the reply is an assistant prefill. Prefills must be replaced when coming from Claude Sonnet 4.5, Claude Sonnet 4, or Claude Haiku 4.5. A Claude Sonnet 4.6 project therefore has only the sampling step on its list, while this Claude Sonnet 4.5 project has both.